**Restrict** is the default value of Claude Tag's **How should Claude work in channels with guests** setting. Under it, Claude doesn't reply in a Slack channel that includes a guest. When someone mentions Claude there, it posts a short notice that it doesn't respond in channels that include guests, with a link to the setting. In a Slack Connect channel, one shared with another company, it posts no notice.